**Skills in a Claude plugin**

Skills are the part of a Claude plugin that teaches Claude the developer's workflows. A skill can convey the sequence of steps to follow, the defaults to apply, and what good output looks like. Developers write skills as `SKILL.md` files inside the plugin. The format has frontmatter and instructions, and a skill can also come with reference files and scripts.